**I was looking at the NOS connector for Claude and assumed it only fetches the newest headlines, with no search. Is that right?**

No, search is included. The NOS connector in the Claude marketplace provides two tools, and one of them is named for searching:

- `latest_articles`
- `search_articles`

Those two make up the complete tool list on the connector's marketplace page. They belong to a connector whose stated job is to let people ask news questions in Claude and get answers based on the best of nos.nl. Its tagline, "View the latest news - Bekijk het laatste nieuws", stresses recent news, but `search_articles` is listed right beside `latest_articles`.